**Q: My synchronous Claude calls set `speed` and `server_timeout_minutes`. Can I copy the same params object into a batch?**

Remove those two first. The Message Batches API, which processes many Messages requests asynchronously, doesn't support `stream`, `speed`, `fallbacks`, `server_timeout_minutes`, or `max_tokens: 0`. Async tools are also unavailable in a batch.

That short list is the exception. Nearly every other Messages API feature carries over, and most beta features do too. When you convert your call-building code, strip the four named parameters, make sure `max_tokens` is not 0, and drop any async tools. Nearly all of what remains can go into a batch request as it is.